A Zoom App can load in a meeting sidebar, the main client panel, a webinar sidebar or another surface of the Zoom client, and these running contexts do not all offer the same APIs. To find out what can be called in the current one, the partner-built Zoom plugin for Claude (in the anthropics/knowledge-work-plugins repository) tells developers, through the running-contexts guide in its zoom-apps-sdk skill, to ask the Zoom Apps SDK directly. The method for that is `getSupportedJsApis()`, awaited and destructured like this:

```javascript
const { supportedApis } = await zoomSdk.getSupportedJsApis();
```